A retired schoolteacher is thinking about letting Claude help with her texts, but she has a practical question first: once she adds the feature, does it get into her conversations and address book right away, or does she get a say?

With Read and Send iMessages, the Claude extension for Apple's Messages app, she gets a say. The extension operates through macOS automation features, which is how it interacts with the Messages app. Before it accesses Messages or Contacts, it requires her explicit permission, and that permission is given through macOS security prompts. So the step that opens access is hers to take: when macOS shows a security prompt, she decides whether to allow it. Until she grants that permission, the extension does not reach her Messages or Contacts.